Working the evening shift for a toy retailer, Ibrahim wants to leave notes for colleagues, label chats, hand them to the right person, postpone some until morning and reply to customers, all without leaving Claude. He asks whether the link to his helpdesk covers those actions.

His team uses Richpanel, and the Richpanel AI connector in the Claude marketplace offers 21 tools. Ten of them work on conversations and tags:

- `add_private_note`
- `add_tags_to_conversation`
- `remove_tags_from_conversation`
- `assign_conversation`
- `create_draft`
- `create_tag`
- `send_message`
- `snooze_conversation`
- `update_conversation`
- `update_conversation_status`

Going by their names, Ibrahim's list maps onto them directly: `add_private_note` for notes, `add_tags_to_conversation` for labels, `assign_conversation` for handoffs, `snooze_conversation` for postponing, and `create_draft` or `send_message` for replies. The connector's other eleven tools are for lookups and analytics.